**How a marketing asset moves through Anthropic's Claude Tag review channel**

Claude Tag puts Claude into chat tools such as Slack, where it picks up a conversation's context, completes the task and posts results back in the thread. Anthropic's legal team uses it for a first pass on marketing content. These steps follow the process that Anthropic described on August 28, 2026.

1. **Post the link.** A marketer asks for legal review by posting a document link in the dedicated Slack channel. The rules and instructions that Claude applies there were set up by product counsel Molly Villagra, who has no engineering background.
2. **Let Claude examine the asset.** Claude looks for issues that concern legal, such as unsubstantiated marketing claims. It can also help check the content's factual statements, because in this channel it has access to the company Slack, an internal knowledge index and the public web.
3. **Work through the flags.** If Claude finds problems, it lists them with specific instructions on how to address each one, and it works directly with the person who requested the review.
4. **Get sign-off on what remains.** Some issues still need a lawyer's approval. For those, Claude tags the appropriate product counsel, who can quickly review the flagged statements.

A team that wants to adapt this workflow first needs Claude Tag in its own workspace. Setup happens at claude.ai/admin-settings/claude-tag, and further information about the product is at claude.com/docs/claude-tag.